On a real-estate listing site, an engineer sees two puzzles in the tracing dashboard. Calls to Claude appeared as standalone traces, unrelated to the page request that caused them. After the site began passing trace context along, some calls stopped appearing at all.

Both follow from how the Claude API handles OpenTelemetry spans. By default, API spans are in their own traces. To nest them under an application's spans, the API reads each request's trace context from the W3C `traceparent` header.

That header carries a sampled flag. When the flag is off, the Claude API doesn't emit the request's span or the spans under it, so the engineer should look at the flag on the missing requests. With the Anthropic SDK, the flag follows the application's sampler. To get the header sent, either set up SDK tracing or, with another client, copy the current span's trace context into the request headers.